**Q: Suppose Westlaw turns up almost nothing on my forum's deposition rules. What is the deposition-prep skill supposed to do then?**

Report and stop. The deposition-prep skill in Anthropic's claude-for-legal litigation-legal plugin has a "no silent supplement" rule. It applies when the configured research tool (Westlaw, CourtListener, Trellis, Descrybe or a firm platform) returns few or no results for the forum's deposition rules or a cite needed for impeachment. Claude reports what was found and must not fill the gap from web search or model knowledge without asking.

It offers four options:

1. Broaden the search query.
2. Try a different research tool.
3. Search the web, with results tagged `[web search — verify]` and checked against a primary source before relying on them.
4. Leave the `[UNCERTAIN]` marker and stop.

A lawyer decides whether to accept lower-confidence sources.